**I've got a Zoom task's ID. How do I read it, change it or get rid of it? I was about to send a PUT for the edit.**

Use PATCH for the edit, since the Zoom plugin's Tasks reference in Anthropic's knowledge-work-plugins repository lists no PUT operation. A single task in the Zoom Tasks API lives at `/tasks/items/{taskId}`, where `{taskId}` is the task's ID, and three methods act on it:

```
GET    /tasks/items/{taskId}   Get task details     getTaskDetail
PATCH  /tasks/items/{taskId}   Update task fields   updateTask
DELETE /tasks/items/{taskId}   Delete a task        deleteTask
```

The names on the right are operation IDs: `getTaskDetail` reads the task, `updateTask` changes its fields, and `deleteTask` removes it.